A city library is redoing its book reservation form, and Samuel, the developer, wants patrons who use only a keyboard or who listen to the page to be able to finish it. The mockup tells him nothing about either group.

Accessibility is one of the five areas that the `design-handoff` skill includes in a developer handoff. The skill is part of the design plugin in Anthropic's anthropics/knowledge-work-plugins repository and has Claude write specs for engineers from a design. Its accessibility part covers four items:

- Focus order
- ARIA labels and roles
- Keyboard interactions
- Screen reader announcements

The skill's output template ends with an "Accessibility Notes" section, which has slots for focus order, ARIA labels needed and keyboard interactions. The library's designer can invoke `/design-handoff` with the form's Figma URL or a description.